The owner of a gift shop is sure that candles sold faster this spring than in winter, yet a quarter-on-quarter comparison shows no change for any item she stocks.

According to the QuickBooks report traps file in Anthropic's Small Business plugin, this is what happens when a comparison is built on `qbo_accounting_get_sales_by_product_summary`. The call ignores the dates requested and always returns year-to-date. Asking for this quarter and last quarter gives the same number twice, so every product's growth rate computes to exactly zero and the trend reads as flat no matter what actually happened.

The file calls this worse than a wrong total, because it destroys every comparison built on it. A "top and bottom performers this quarter" section is silently a year-to-date list. Skills are told never to report period-over-period product growth from this call.